A language-learning app wants students to send photos of handwritten exercises to its agent. The server runs on Kubernetes, a private Google Cloud Storage bucket is ready with access granted, and the developer needs to connect the two.

On self-hosted Claude Managed Agents, naming a file store turns on the Files API (preview). Set `server.config.files.store` in the server values file and add 1 GiB of memory. Starting from the chart's default memory:

```yaml
server:
  resources:
    requests: {memory: 2560Mi}
    limits: {memory: 7Gi}
  config:
    files:
      store: {backend: gcs, gcs: {bucket: <bucket>}}
```

The `store` value differs on other clouds:

- Amazon S3: `{backend: s3, s3: {bucket: <bucket>, region: <region>}}`
- Azure Blob Storage: `{backend: azure, azure: {account: <account>, container: <container>}}`

Then apply the change and read the startup store test in the server logs. Copying files in and out of sandboxes is a separate switch on Kubernetes.